Every time the endpoint team at a shipping company adjusts a Claude Desktop setting, someone edits the device profile and pushes it out again. They would like the app to take its settings from a remote address instead. Bootstrap configuration, Claude Desktop's remote form of configuration, serves this purpose, and it uses the JSON shapes of the settings.

Claude Desktop v1.10628.0, released on 2026-06-02, added three MDM keys for it, which are deployed by plist or registry:

- `bootstrapEnabled` is a boolean that tells the app to use bootstrap config.
- `bootstrapUrl` is a string that holds the bootstrap config URL.
- `bootstrapOidc` is an object that holds the bootstrap OIDC parameters.

The team sets `bootstrapEnabled` to true, puts its address in `bootstrapUrl`, and places its OIDC parameters in `bootstrapOidc`. Devices need v1.10628.0 or later.